**Did Airtree vet Claude Cowork before letting staff use it?**

It did. According to Partner Jackie Vullinghs, Claude Cowork went through an initial assessment by Airtree's IT Security, Risk and Compliance managers before the venture capital firm put it into use. Airtree also maintains a record of usage for accountability. Vullinghs described both measures when Anthropic asked how Cowork fits the requirements of a fund that handles sensitive information across the investment lifecycle. They sit alongside the firm's rule that a human must verify and review Cowork-generated content before it informs a decision or is published.